**Q: I assumed my connector logins and cloud storage would follow my projects from the Claude Science app into Claude. They're gone. Why?**

They aren't part of the move. Connector sign-ins, custom connectors and cloud storage connections from the standalone Claude Science app don't transfer automatically, so you set them up again in Claude, wherever Claude supports them.

On Team and Enterprise plans, custom connectors typically take two people: an Owner usually adds the connector, and then you connect to it with your own account. On Pro, Max and Ultra, the last screen after adding your work has an **Add** button for some of your custom connectors, which saves retyping them.